**Automatic or by request**

While you work in Claude for Excel, Claude for PowerPoint, Claude for Word, or Claude for Outlook, Claude may follow a reusable task recipe without being told to, because it is relevant to what you're doing. That recipe is a Skill, and automatic application is one of two ways it gets used. When you want a specific one, direct invocation is the other way: enter `/` in the sidebar and pick the Skill yourself.